**Which terms apply when Claude is reached through another provider?**

Some people use Claude through a platform or service provider other than Anthropic. To learn which agreement governs that use, they should read the terms of service of the third-party platform, because those are the terms that apply in such cases. This matters to anyone looking into Anthropic's Data Processing Addendum (DPA), which is accepted by accepting Anthropic's Commercial Terms of Service for commercial products such as Claude for Work and the Claude API.